The disable-and-re-run test checks whether an eval measures the mechanism that a hillclimb is about to tune in a Claude-powered app. Turn the mechanism off, for example a memory store the agent writes to, and run the eval again. If the score barely drops, the eval is not measuring that mechanism, and no amount of tuning it will show up in the results.